To run authorization, validation and logging as separate callbacks before a tool call, give the Claude Agent SDK one matcher entry per callback under the same event. The hooks run in parallel, so each must stand alone. In the TypeScript code below, the three names are placeholders for functions you write. Python wraps each entry in `HookMatcher`, as in `HookMatcher(hooks=[audit_logger])`, and passes the list under `"PreToolUse"` in the `hooks` argument of `ClaudeAgentOptions`.

```typescript
const options = {
  hooks: {
    PreToolUse: [
      { hooks: [authorizationCheck] },
      { hooks: [inputValidator] },
      { hooks: [auditLogger] }
    ]
  }
};
```